**`owner_user_id`: locating a former member's plugins**

`owner_user_id` filters the Claude Enterprise Plugins API inventory by the member who owns the plugins, and it keeps working for people who have been removed from the organization. Removal leaves their plugins in place under their `user_id`, so an administrator can find, review and remove that content. API deletion of a member-owned plugin requires a `manual` marketplace. Deleting the member's account is no substitute for this cleanup, because the plugins can stay in the inventory afterward.